Developers who want to run the Zoom Video SDK inside a popular web framework such as Next.js need a starter project and working code patterns, for example for signing session tokens on the server and loading the SDK in the browser. Official quickstart links and such patterns are collected in one web document of the video-sdk skill in the Zoom plugin. That plugin is partner-built, helps Claude plan, build and debug Zoom integrations, and lives in Anthropic's knowledge-work-plugins repository on GitHub. The document is titled "Framework Integrations".